`tools[].max_tokens`, set on the advisor tool definition in a Claude API request, limits the advisor model's output for each call. The advisor tool gained this parameter on June 2, 2026. Capping the output reduces latency and output token cost, which suits workloads that have no need for full-length advisor responses.

```
tools[].max_tokens
```